The `tres-upload-tx-header-validation` skill in the TRES Finance plugin for Claude Code names three cases in which it should not be triggered. A contacts import CSV should use `tres-import-contacts` instead. A wallet upload CSV should use `tres-wallets-upload` instead. General CSV parsing that is unrelated to bulk transaction upload headers is also excluded from the skill.